**Finding the organization ID in a Claude Tag token**

Your organization ID shows up in two places in each identity token Claude Tag sends to a gateway you run. One is inside the token's subject, which identifies a single agent (Claude's identity in a Slack channel) in a single organization and starts with `wimse://identity.anthropic.com/org/<your organization ID>/agent/`. The console labels that opening string the **Subject prefix**, and the claim holding the subject is `sub`. The other place is a claim containing the ID alone, named `tenant`.